# How to add a one-turn system message in the beta Messages API

The `messages` array of the beta Messages API (`POST /v1/messages`) takes `role: "system"` entries alongside `user` and `assistant` messages. These steps add an instruction that Claude sees for a single user turn.

**1. Write the content.** `content` is optional on a system message. It is either a string or an array of text blocks, tool addition blocks and tool removal blocks.

**2. Choose a lifetime with `clear_at`.** The default, `"never"`, renders the text on every request that includes the message. `"next_user_message"` renders it only for the user turn it follows. The field is permitted only on system messages.

**3. Optionally set the effort.** A per-message `output_config` applies per turn. Its `effort` takes `low`, `medium`, `high`, `xhigh` or `max`; a higher level may produce more thorough analysis but takes longer. `format` does not belong here, because it remains top-level only.

```json
[
  {"role": "user", "content": "Find the bug in this sorting routine."},
  {
    "role": "system",
    "content": "List every edge case you checked.",
    "clear_at": "next_user_message",
    "output_config": {"effort": "high"}
  }
]
```

**4. Keep resending the message.** After a later `role: "user"` message joins the array, the model is no longer shown the system text. The message still stays in `messages`, and you send it unchanged.

**5. Avoid empty messages.** An empty `output_config` of `{}` is accepted when the message carries content. A system message that has no content and no `output_config` fields is rejected.